Three different date stamps turn up when a developer at a craft brewery searches old projects for the snippet that lets Claude run calculations on fermentation readings. She is starting a new batch-tracking service and wants to begin on the newest option.

The feature is the code execution tool on the Claude API, which lets Claude run Bash commands and work with files in a sandboxed container. Its latest version is `code_execution_20260521`. Two other versions are also current: `code_execution_20250825` and `code_execution_20260120`. Each one builds on the version before it, and every supported model accepts all three. Her tool definition is:

```json
{"type": "code_execution_20260521", "name": "code_execution"}
```

One model is an exception in behavior. Claude Haiku 4.5 accepts the newer types, but programmatic tool calling and REPL state persistence aren't available on it, so the newer versions act like `code_execution_20250825`.